**Q: Claude Code flickers in my terminal and it's driving me up the wall. Anything I can turn on to calm it down?**

There is an opt-in rendering mode for that. Claude Code 2.1.89, released April 1, 2026, added the `CLAUDE_CODE_NO_FLICKER=1` environment variable, which opted you into flicker-free alt-screen rendering with virtualized scrollback. One way to set it for a single launch in a Unix-style shell is:

```bash
CLAUDE_CODE_NO_FLICKER=1 claude
```

In that release you had to set the variable yourself to get the mode. Version 2.1.97 (April 8, 2026) later added a focus view to `NO_FLICKER` mode, toggled with `Ctrl+O`, showing the prompt, a one-line tool summary with edit diffstats, and the final response.